**What a custom skill is in Claude**

A custom skill gives Claude specialized knowledge or a workflow that belongs to one organization or to one person's way of working. Its size can range widely. Some skills hold a few lines of instructions, and others are multi-file packages that include executable code.

Skills are offered on the Free, Pro, Max, Ultra, Team, and Enterprise plans, and code execution must be enabled for them to work. Claude Code users have skills in beta, as do all API users who use the code execution tool.

**Anatomy**

Each skill is a directory. The one file that the directory cannot do without is `skill.md`, the core of the skill. That file has to open with YAML frontmatter, a block of metadata that carries two required fields, `name` and `description`. A skill may add further metadata, instructions for Claude, reference files, executable scripts, or tools. One optional metadata field is `dependencies`, which lists the software packages that the skill requires:

```yaml
dependencies: python>=3.8, pandas>=1.5.0
```

**How the content is layered**

Skills follow a system called progressive disclosure, in which detail is arranged in levels. The metadata in `skill.md` is the first level. It carries just enough information for Claude to know when the skill should be used, without loading everything that the skill contains. The markdown body of `skill.md` is the second level, and Claude turns to it after reading the metadata if it is needed.